**Q: I'm building a map widget for an MCP app, and the shape data is huge. Claude has no use for it, but the widget can't draw without it. How do I get it there?**

Keep it out of the tool result. The payload-budgeting reference of the `build-mcp-app` skill, in the mcp-server-dev plugin, says that geometry, image bytes, or any blob the widget needs but Claude doesn't should be served by a separate tool. The widget calls that tool itself after mount, using `app.callServerTool`:

```js
const topo = await app.callServerTool({ name: "get-topojson", arguments: { level } });
```

Here `get-topojson` is the helper tool and `level` is its argument. This matters because hosts such as claude.ai and Claude Desktop cap tool-result text.